One insurance-quote chatbot, six regional teams, six languages: the platform lead wants a cheat sheet so that every team shows Claude's replies live while tools run. Pasting one team's flag into another team's code will not work, because each Claude SDK enables streaming on the beta tool runner (the helper that automates the tool-calling loop) in its own way.

| SDK | How streaming is enabled |
| --- | --- |
| Python | pass `stream=True` |
| TypeScript | pass `stream: true` |
| C# | call `runner.Streaming()` |
| Java | call `runner.streaming()` |
| Ruby | call `runner.each_streaming` |
| Go | construct with `NewToolRunnerStreaming`, iterate `runner.AllStreaming(ctx)` |

Python and TypeScript take a parameter at creation. C#, Java and Ruby take a method call on the runner. Go needs a different constructor. A team on PHP should know that its tool runner does not currently stream, and a Rust team has no runner and writes the manual loop.